Response validation in the Anthropic Java SDK is an upfront check that a Claude API response is completely well-typed. It is off by default and comes in three scopes: one response object, one request, or every method call on a client.

```java
// One response object
Message a = client.messages().create(params).validate();

// One request
Message b = client.messages().create(params,
    RequestOptions.builder().responseValidation(true).build());

// Default for all method calls
AnthropicClient validatingClient = AnthropicOkHttpClient.builder()
    .fromEnv()
    .responseValidation(true)
    .build();
```

Here `client` is an `AnthropicClient` and `params` is a `MessageCreateParams`. Without any of these, `AnthropicInvalidDataException` waits until a mismatched property is accessed.